**`<APP_ID>` and its two uses**

`<APP_ID>` is the GUID client ID of the Microsoft Entra app registration that represents the Claude API audience. With Entra Workload Identity on Azure Kubernetes Service (AKS), it shows up twice. In the pod's token request, it forms the scope that asks Entra for a token addressed to that audience. In the Anthropic federation rule, it is the `match.audience` value for v2.0 tokens.

```text
scope:          api://<APP_ID>/.default
match.audience: <APP_ID>
```

Take the rule's `audience` from the exact `aud` claim of a decoded Entra token.